**Is the Claude Code skill format specific to Claude Code?**

The skills you write for Claude Code are built on a standard that is open and that multiple AI tools can work with. Its name is Agent Skills (agentskills.io). Not everything a Claude Code skill can do comes from that standard, however. Features like invocation control, subagent execution and dynamic context injection are additions that Claude Code layers on top of Agent Skills.